The function `swap_in` takes three arguments in a Python implementation of background compaction (Claude API, beta `compact-2026-09-04`): `history`, the live message list; `summary`, the compaction response; and `sent`, the number of messages the request held. When `stop_reason` is `"compaction"`, it puts the compaction block at the front of the history as the content of an `assistant` message. Otherwise it changes nothing.

```python
def swap_in(history, summary, sent):
    if summary.stop_reason == "compaction":
        history[:sent] = [{"role": "assistant", "content": summary.content}]
```